**Half our test machines show a consent prompt for bootstrap settings and half don't. Same server, same response. What's different?**

Compare how `bootstrapUrl`, the key pointing Claude Desktop at your configuration server, got onto each machine. That decides the default:

- Machine-scoped device management (`HKLM` policy on Windows, a configuration profile on macOS, `/etc/claude-desktop` on Linux): delivered values are trusted with no prompt, because the admin has already made a device-level decision.
- A local configuration file or user-scope registry policy: the **Apply settings from your organization?** dialog is shown for values that need consent.

On Windows, then, registry policy alone doesn't guarantee silence, since its scope matters. These are defaults, so also check whether `trustBootstrapDelivery` is set, because it overrides them in either direction.